**Q: The cites in my cease-and-desist draft came from our own template, so they don't need checking again, right? I'm using the ip-legal plugin.**

They do need checking. The cease-desist skill in the ip-legal plugin, from Anthropic's claude-for-legal repository, treats every `[CITE:___]` placeholder as unverified until it has been run through a citator, and it applies the same rule to every cite carried over from a template or from authority that was provided. Coming from your template does not exempt a citation.

Before the letter is sent, each cite has to be verified as good law on a legal research platform. The skill gives its reason directly: fabricated or misquoted cites in sent assertion letters are professional responsibility exposure.